Before a university fundraising office links its Salesforce system to Claude, the IT coordinator writes a short internal guide. She wants the guide to state exactly how many tools the link brings and how each name is spelled.

The Salesforce connector's page in the Claude marketplace on claude.com answers this under the heading "Tools." The connector, which the page calls the Salesforce MCP Server, provides five tools:

```
describe
discover
dispatch
dispatch_readonly
display_widget
```

All five names are lowercase, and two of them contain an underscore: `dispatch_readonly` and `display_widget`. Her guide should list `dispatch` and `dispatch_readonly` as separate entries, because the marketplace page shows them as two tools. For context she can add the listing's own description, which says that the server lets teams securely access Customer 360 data and Salesforce capabilities without leaving the chat.